**Q: With the S&P Global - Adaptive Retrieval plugin for Claude, I have to pick the dataset and write the queries myself, right?**

No, the plugin handles both steps. With S&P Global - Adaptive Retrieval, a plugin in the Claude marketplace, you submit a natural language query, meaning a request written in ordinary words. The system then dynamically routes across S&P Global data sources, which its listing describes as ranging from Market Intelligence to Energy data. It generates the queries itself and assembles the results automatically, and those results are cited. Your part is to state the question, while the choice of data sources, the query writing and the assembly of results are done by the system.